The "Pitch an Idea" workflow of the scientific-problem-selection skill, in the bio-research plugin of Anthropic's anthropics/knowledge-work-plugins repository, covers the early stages of problem selection and evaluation with four numbered modules that it calls skills. Skill 1, Intuition Pumps, refines and strengthens the idea. Skill 2, Risk Assessment, identifies and manages project risks. Skill 3, Optimization Function, defines success metrics. Skill 4, Parameter Strategy, determines what to fix and what to keep flexible.